`network.allowedDomains` in Anthropic Sandbox Runtime (srt) is the array of domains that sandboxed processes may reach. Network configuration follows an allow-only pattern, so all access is denied by default and an empty array means no network access. Wildcards such as `*.example.com` are supported. Adding a `:port` suffix limits an entry to that destination port, and an entry with no port matches any port.

```json
{
  "network": {
    "allowedDomains": ["api.example.com:443", "*.example.com:8443"],
    "deniedDomains": []
  }
}
```